**Q: Does the Telegram plugin's setup skill ask for a general-purpose shell? I assumed anything that writes config files would need full Bash.**

It doesn't. The `/telegram:configure` skill, part of the Telegram plugin in Anthropic's claude-plugins-official repository, declares a short list of allowed tools in its frontmatter. It names Read and Write for files, and its Bash entries cover just four command patterns:

```yaml
allowed-tools:
  - Read
  - Write
  - Bash(ls *)
  - Bash(mkdir *)
  - Bash(echo *)
  - Bash(chmod *)
```

Three of those commands appear directly in the skill's steps. It uses `echo` to print the resolved state directory, `mkdir -p` to create that directory, and `chmod 600` on the `.env` file that holds the bot token.